**`MemoryMax` for a Claude Code self-hosted runner under systemd**

`MemoryMax`, set on the runner's systemd unit, limits the memory of a Claude Code self-hosted runner that runs without a container. Run one runner per host in this setup, because runners using the same `--base-dir` on one filesystem share the repositories cloned there. At `--capacity 1` with no `checkout` hook, for example, their sessions on one repository can work in the same checkout at once. To run several runners on one host, give each a container. Self-hosted environments are in public beta on Team and Enterprise plans.